Hannah administers Claude for a 40-person design agency. She would rather Claude's web searches not lean on where staff happen to be sitting, and she has drafted an email asking everyone to change a setting by hand.

She can make the change herself. An administrator can disable the use of location data to enhance Claude product features like web search. The control is in the Team Plan settings or the Enterprise Plan settings, depending on the plan the organization has. It concerns the optional, city/region-level location that Claude may determine from a member's IP address.

Her announcement to staff should include one limit. Anthropic also infers coarse-grained location at the country/region level for security and anti-abuse. That use is mandatory, and the administrator setting does not turn it off.